`http://localhost:*/callback` is the form of redirect URI that accepts any port for a desktop or CLI app using signing in with Claude (beta). The asterisk stands where the port number would go, and it belongs in the registered value. The authorization request itself carries the real port in `redirect_uri`. For an app that happens to be listening on port 49210, the two values look like this:

```text
Registered:  http://localhost:*/callback
Sent:        redirect_uri=http://localhost:49210/callback
```